Microsoft Foundry, Claude Platform on AWS, Amazon Bedrock outside AWS GovCloud, and both variants of Claude Models on Google Cloud (Google managed and Anthropic managed) can all resume stopped Claude turns, as can the Claude API. On the cloud platforms, as on the Claude API, the request sends the beta header `resumption-2026-10-08`. The terms that apply are the Beta Services section of the Service Specific Terms and the customer's agreement with Anthropic, for example the Commercial Terms of Service. The feature, in beta on all of these platforms, is Resumable Messages.